**Managed Agents versus the Messages API in eligibility ratings**

Claude Managed Agents and the Messages API share one of Anthropic's feature eligibility tables, the one for platform features, but the ratings in it describe the Messages API. Some features listed there are offered in only one of the two products. Managed Agents follows a separate and much narrower rule: no feature qualifies for HIPAA readiness, and no feature qualifies for legacy zero data retention (Legacy ZDR), with one exception. Self-hosted Managed Agents are eligible under Legacy ZDR. That exception doesn't extend to HIPAA readiness.